**In the Problem Ideation Document from the bio-research plugin's Intuition Pumps skill, "The Approach" is just a free-form list of methods, right?**

No, it also has to classify the project. "The Approach" explains how the biological question will be answered, and it must specify two things: whether the work is perturbation, measurement or computation, and whether it is logic or technology. In this skill from Anthropic's bio-research plugin, technology means building new tools, and logic means finding novel ways to apply them. Developing tissue-clearing techniques is measurement technology, for example, while using tissue clearing to study liver fibrosis is measurement logic.

The nearby item "Why It Matters" has its own prescribed framing: it states potential impact as generality × learning, or as technology development.